A site reliability engineer is preparing a gradual launch and wants the rollback plan on the same page as the project's status.

For heavyweight software projects, the project-artifact skill in anthropics/claude-plugins-official offers three optional tabs on the status page it builds from Claude Code:

- **Architecture** covers protos, topology, a file-by-file view and trust boundaries called out as boundaries.
- **Findings & fixes** lists review or adversarial findings as `# · bug · fix`, with old rounds in `<details>`.
- **Rollout & rollback** holds the gate ramp, metrics and thresholds, rollback steps, a "goes wrong at 50%" runbook and what "done" looks like.

His plan belongs in the third tab. None of the three is mandatory: the skill's rule is to add a tab only when there is real content, so he can leave out the other two.